Clay, a platform that helps RevOps and growth teams run personalized sales outreach, added Claude to its product in April, according to Anthropic's case study of the company. The case study reports that adoption among Clay's users started high and had steadily increased since that addition. Clay's platform allows each user to pick a preferred AI model.